A session volume on Kubernetes, in self-hosted Claude Managed Agents, is the per-session storage for `/workspace`, where the agent keeps its files. It stays until one of two things happens: the session ends, or the session passes an idle limit. That idle limit is a value that you set.